**The status bar shows Manual but the teammate edits without asking**

In Claude Code's experimental agent teams (enabled with `CLAUDE_CODE_EXPERIMENTAL_AGENT_TEAMS=1`), an in-process teammate set to Manual may keep editing without a prompt. The cause is the lead, the coordinating session: while it is in `acceptEdits`, `auto`, or `bypassPermissions` mode, in-process teammates outside plan mode use its mode. The fix is to select the agent panel's `main` row, press Enter, and switch the lead to Manual. Expect more prompts afterward, because the lead and every other teammate in Manual mode will also ask.